**Disclaimer in the finance plugin's journal-entry skill**

The `journal-entry` skill in Anthropic's finance plugin (GitHub repository anthropics/knowledge-work-plugins) carries a notice marked as important: "This command assists with journal entry workflows but does not provide financial advice. All entries should be reviewed by qualified financial professionals before posting." The review requirement applies to every entry that the skill prepares, whatever its type.